**A colleague says Fable "recovers from refusals by itself." Mine doesn't.**

*Same model, `claude-fable-5-2`, same Claude API. Her declined prompts come back answered and mine come back empty-handed. What is she doing differently?*

Most likely her requests include the `fallbacks` parameter and yours don't. Server-side refusal fallbacks are an opt-in beta feature. When a Claude Fable 5.2 request names a fallback model and Fable 5.2 declines on policy grounds, the API runs the identical request again on that fallback model, inside the call you already made. Leave the parameter out and a refused request stops right there.

The recommendation is to include `fallbacks` in `claude-fable-5-2` code by default. In TypeScript that means `client.beta.messages.create` with `betas: ["server-side-fallback-2026-07-01"]` and `fallbacks: [{ model: "claude-opus-4-8" }]`. The fallback model can still refuse.